Starting a C++ file for the Zoom Video SDK on Linux takes three includes and one macro, going by the quick start in the Zoom plugin's `video-sdk/linux` skill in anthropics/knowledge-work-plugins. All of them come ahead of the call that creates the SDK object:

```cpp
#include "zoom_video_sdk_api.h"
#include "zoom_video_sdk_interface.h"
#include "zoom_video_sdk_delegate_interface.h"

USING_ZOOM_VIDEO_SDK_NAMESPACE

// 1. Create SDK
IZoomVideoSDK* sdk = CreateZoomVideoSDKObj();
```

The headers are the API, interface and delegate interface files, and the namespace macro is `USING_ZOOM_VIDEO_SDK_NAMESPACE`.